Marisol administers a clinic network's Claude organization, which uses the HIPAA-ready configuration. Her communications team has brochure layouts on the old design site and wants them inside Claude before that site shuts down.

The site is standalone Claude Design (claude.ai/design), which closes on December 14, 2026. In an organization with the HIPAA-ready configuration, projects can move to Claude once an owner turns on Artifacts and Design in Organization settings > Artifacts. Each project arrives private to its owner. Design systems take two more steps: an owner also turns on Design systems, and an Owner or Primary Owner uses "Move everything."

Moved projects, moved design systems, and standalone Claude Design itself aren't covered under the organization's BAA (Business Associate Agreement). Marisol's team must keep PHI (protected health information) out of all of them.